Lena is a freelance data analyst who subscribes to Claude Max. She wants to write a small script that sends survey comments to Claude programmatically, but she has held back because she fears that her experiments will turn up as surprise line items on her subscription bill.

Her subscription already includes something for this. Claude Max, Ultra, and Team plans include monthly credits for the Claude API, the interface that programs use to call Claude. That API usage is never charged to the Claude plan, so Lena's script will not add charges to her Max subscription. A colleague on Claude Ultra has monthly API credits too. On a Claude Team plan, the credits for all seats are pooled into one monthly balance, capped at $500. The Claude Help Center's article on monthly API credits for Max, Ultra, and Team plans gives further detail.